**Renaming an agent in Claude Managed Agents: do I have to send back the system prompt, tools and everything else too?**

No. On an agent update (`POST /v1/agents/{id}`), any field missing from the request keeps its stored value, so a rename needs only the new name:

```json
{"name": "Release notes writer"}
```

The agent's `system`, `description`, `tools`, `mcp_servers`, `skills` and `model` come through untouched.

One place works differently: the inside of a `model` object that you choose to send. There, omitted fields other than `effort` are not preserved. Sending `{"model": {"id": "claude-opus-5-6"}}` without `inference_geo` clears the agent's inference geo pin, the setting that fixes which geography serves its model requests. When nothing about the model is changing, leave `model` out of the request altogether.